Opus is represented by seven models in Claude Managed Agents (beta): `claude-opus-5-6`, `claude-opus-5-5`, `claude-opus-5`, `claude-opus-4-8`, `claude-opus-4-7`, `claude-opus-4-6` and `claude-opus-4-5-20251101`. The model is part of an agent's definition. With the Python SDK on the Claude API, the ID goes in `model`:

```python
from anthropic import Anthropic

client = Anthropic()

agent = client.beta.agents.create(
    name="Coding Assistant",
    model="claude-opus-5-6",
    system="You are a helpful coding assistant. Write clean, well-documented code.",
    tools=[
        {
            "type": "agent_toolset_20260401",
            "configs": [
                {"name": "web_search", "enabled": False},
                {"name": "web_fetch", "enabled": False},
            ],
        },
    ],
)
```